**`client.beta.sessions.events.stream` does not promise to last the whole turn**

One connection opened with `client.beta.sessions.events.stream` in the Anthropic Python SDK may cover only part of a Claude Managed Agents turn. It can stop in two ways: by failing, or by ending with no error while the turn is still in progress. Neither means the agent is done. The client opens the stream again, as often as needed, until it reads the status event that ends the turn: `session.status_terminated`, or `session.status_idle` with a `stop_reason.type` other than `requires_action`.